A head of equity research wishes his team could cover more companies and revisit them more often without the reports getting thinner. He asks what changed for analysts at a firm that gave everyone an AI assistant.

Anthropic's financial services guide to building autonomous AI agents reports on Norwegian Bank Investment Management (NBIM), which manages Norway's sovereign wealth fund. According to the guide, Claude transformed NBIM's workflows within the first year, enabling analysts to analyze more companies, increase the frequency of their analysis and improve its quality. Those are the three things he cares about: breadth, frequency and quality. The guide adds that adoption reached the whole organization, with employees using Claude for everything from complex financial analysis to coding and personal productivity, so the use went beyond the analysts themselves.